**Questions a Java team asks before adopting the Claude API SDK**

*What does the Java SDK cover?*
It supports the Claude API, and it supports tool use with annotated classes. The annotated-class form of tool use is in beta.

*Can we build on the Agent SDK from Java?*
Not yet. The Agent SDK is not available for Java, so a Java project plans around the Claude API support that the Java SDK provides.

*Where do we find the client?*
The client types are `AnthropicClient` and `AnthropicOkHttpClient`. Look for them under the import prefixes `com.anthropic.client` and `com.anthropic.client.okhttp`. They are not part of the `com.anthropic.models` packages, which hold request and response types.

*Our code needs `JsonValue`. Is it one of the message types?*
No, it is in `com.anthropic.core`, together with `JsonField` and `JsonSchemaLocalValidation`. `StreamResponse` is close by but in a subpackage, and its full name is `com.anthropic.core.http.StreamResponse`.

```java
import com.anthropic.core.JsonField;
import com.anthropic.core.JsonSchemaLocalValidation;
import com.anthropic.core.JsonValue;
import com.anthropic.core.http.StreamResponse;
```

*What do we import for a `catch` block?*
The SDK has typed exceptions, meaning exception classes with specific names that code can catch by type. They are collected in `com.anthropic.errors`. `AnthropicServiceException`, `RateLimitException` and `NotFoundException` are three of them, and the package contains others.

```java
import com.anthropic.errors.AnthropicServiceException;
import com.anthropic.errors.NotFoundException;
import com.anthropic.errors.RateLimitException;
```